Three minutes without new rows is enough to declare a worker failed during the gap inventory fan-out in Anthropic's Claude Code Migration Kit. Claude is instructed to pull that worker's rows back from the journal or disk and to report that it stalled. The underlying requirement is that each worker's shard, its own portion of the inventory, gains rows from one poll to the next, a rule the kit's prompt calls the progress invariant.